**Our job alerts every single day on the same `setting_changed` attestation. How often should it fire?**

Once per new state. In the Compliance API's Security posture daily check, suppose the newest stored activity is `attested`, `changed`, or `renewed`, and its `created_at` equals the response's `attested_at`. If `state` is `review_due`, `check_passing`, or `setting_changed`, the verdict is Expected, and the attestation is not in effect.

Act the first time each new state appears, without waiting for an Activity Feed activity, and stay quiet while it repeats. A return to `in_force` resets this, so a later move back to `setting_changed` calls for acting once again. Treat a `null` `state` as `in_force`.